Checking the citations in an earnings update means confirming several things: SEC filings are hyperlinked to the EDGAR viewer, no URL is left as plain text, and key statistics are footnoted. A change in guidance must point to the current and the prior guidance materials, and the beat/miss comparison must name a dated consensus provider. The report closes with a "Sources" section giving URLs for all materials. These items make up part of the verification checklist in earnings-analysis, a skill in Anthropic's GitHub repository anthropics/financial-services.